**How many cases does a `CodeExecutionToolResultBlock` have?**

*I figured it's success or error, same as the bash result block in the Anthropic Go SDK, so a simple if/else should do. Right?*

An if/else misses one. Switch on `b.Content.Type` with three branches. `"code_execution_result"` offers a readable `Stdout` and a `ReturnCode`. `"encrypted_code_execution_result"` has no readable stdout, though `ReturnCode` and `Stderr` are still there. Whatever else appears is an error, found in `ErrorCode`.

```go
case anthropic.CodeExecutionToolResultBlock:
    switch b.Content.Type {
    case "code_execution_result":
        fmt.Println("stdout:", b.Content.Stdout, "exit:", b.Content.ReturnCode)
    case "encrypted_code_execution_result":
        fmt.Println("exit:", b.Content.ReturnCode, "stderr:", b.Content.Stderr)
    default:
        fmt.Println("error:", b.Content.ErrorCode)
    }
```

The Claude API can return this block when another tool in the request lists code execution in its `AllowedCallers`, which `web_search_20260209` and later do by default.